A payload older than roughly 5 minutes should not be accepted by a Claude Managed Agents webhook handler, and neither should one with a bad signature. You do not write either check yourself: the SDK performs both and then gives back the parsed event, and hand-rolling the verification is advised against in every language. Look for the `beta.webhooks.unwrap` binding in your language's SDK. In Python, where `raw_body` and `request_headers` are the unmodified request parts, the method is `client.beta.webhooks.unwrap()`:

```python
event = client.beta.webhooks.unwrap(raw_body, headers=request_headers)
```